A tooling lead is handed a one-phrase explanation for out-of-tolerance shafts, "bad material", and cannot see how the material would have changed the dimension or which part of the story has proof.

Step 3 of the root-cause-capa skill in Anthropic's Claude for Manufacturing plugin states each candidate cause as a chain rather than a label. Its illustration is: material lot variation → hardness above nominal → tool wear accelerated → dimension drift.

Every link in the chain carries its own two lines, For and Against, each citing the source record. One For and one Against for the whole candidate is not enough. The skill attaches evidence link by link because a link with no evidence is where the reasoning is actually weak. If a link has nothing under For, it is named as the weak point of that chain, in those words.